**Time formats and reports in Canopy**

"2h 30m", "1d" and "3h" are the example formats for entering durations, which apply to estimates set on issues and to logged work. The app is meant to calculate the remaining estimate and to total an epic's time from its child issues. Reporting is offered at three levels: issue, sprint and user. All of this makes up the time tracking feature of Canopy, the JIRA-like application described in `prompts/canopy/BUILD_PLAN.md` in the archived repository anthropics/riv2025-long-horizon-coding-agent-demo.